**Q: I tagged my Agent Proxy image `:latest`. Can the Deployment just use that tag and run on any node?**

No on both counts, if you follow the example. The Deployment manifest for Claude Code's self-hosted Agent Proxy (public beta), saved as `agent-proxy-deployment.yaml`, references the image by registry and `sha256` digest. Pinning images by digest is one of the conditions for running the proxy in a pod. The manifest also targets a node pool that runs only the proxy. These are the relevant lines of the pod spec:

```yaml
nodeSelector:
  <pool-label>: <pool-name>
tolerations:
  - key: <pool-taint-key>
    operator: Exists
    effect: NoSchedule
containers:
  - name: agent-proxy
    image: <your-registry>/agent-proxy@sha256:<digest>
```

Replace `<your-registry>` and `<digest>` with your image's values, and the three pool placeholders with that pool's label and taint.